`ANTHROPIC_LOG` is the environment variable that enables logging in the Anthropic Java SDK, the library that gives Java applications access to the Claude API. Setting it to `info` turns logging on:

```bash
export ANTHROPIC_LOG=info
```

Setting it to `debug` makes the log output more verbose than the `info` setting does:

```bash
export ANTHROPIC_LOG=debug
```